**`AsyncTools` (Go SDK, Claude Managed Agents, beta)**

`AsyncTools` is the field of `anthropic.BetaSessionNewParams` that enables async tools on a new Managed Agents session. It takes a union, `anthropic.BetaManagedAgentsSessionAsyncToolsParamsUnion`, and not a boolean. Setting the union's `OfEnabled` variant to a pointer to an empty `anthropic.BetaManagedAgentsSessionAsyncToolsEnabledParams` turns the feature on. The `agent` and `environment` values below were created earlier.

```go
session, err := client.Beta.Sessions.New(ctx, anthropic.BetaSessionNewParams{
    Agent: anthropic.BetaSessionNewParamsAgentUnion{
        OfString: anthropic.String(agent.ID),
    },
    EnvironmentID: environment.ID,
    AsyncTools: anthropic.BetaManagedAgentsSessionAsyncToolsParamsUnion{
        OfEnabled: &anthropic.BetaManagedAgentsSessionAsyncToolsEnabledParams{},
    },
})
if err != nil {
    panic(err)
}
```